# Cause and effect: four HTTP surprises in the Anthropic Python SDK

The Anthropic Python SDK talks to the Claude API through `httpx2`, a fork of `httpx` with a compatible API. The first three rows of this table follow from the two being separate packages.

| What the developer did | What happens | What to do |
| --- | --- | --- |
| Passed a client from `httpx` as `http_client` | `TypeError` | Pass an `httpx2` client |
| Relied on `respx`, `pytest-httpx`, Sentry's `httpx` integration or OpenTelemetry's `HTTPXClientInstrumentor` | The tool patches `httpx` and by default sees no SDK requests | Call `httpx2.alias_httpx()` once, before `httpx` is imported |
| Put that call in `conftest.py` for `respx` or `pytest-httpx` | It runs after their plugins have imported `httpx` | Load it from a module with `-p` |
| Gave `DefaultHttpxClient` both `proxy` and `transport` | Requests use the proxy and ignore the transport | Drop `proxy` if the transport is the one wanted |

**On the first row.** Among `httpx2` clients, prefer the SDK's own `DefaultHttpxClient` or `DefaultAsyncHttpxClient` to `httpx2.Client` or `httpx2.AsyncClient`. They carry over default configuration such as timeouts and connection limits. A proxied client looks like this:

```python
from anthropic import Anthropic, DefaultHttpxClient

client = Anthropic(
    http_client=DefaultHttpxClient(proxy="http://my.test.proxy.example.com"),
)
```

**On the third row.** Write a small module of your own, here named `early_alias.py`:

```python
import httpx2

httpx2.alias_httpx()
```

Then have pytest load it ahead of the mocking plugins:

```bash
python -m pytest -p early_alias
```